Before merging a new admin tool, a QA engineer at a fintech startup has to write a test for the step that looks up one of the company's Claude environments. His current check only confirms that some text came back, which would pass on almost anything.

The step calls the Claude API's Get Workspace endpoint (beta), `GET /v1/organizations/workspaces/{workspace_id}`, and its success case gives him two precise things to assert. A successful call responds with HTTP status 200. The body is a JSON `BetaWorkspace` object whose `type` field is `"workspace"`. An excerpt of the example response:

```json
{
  "id": "wrkspc_01AbCdEfGhJkLmNpQrStUvWx",
  "name": "Workspace Name",
  "type": "workspace"
}
```

His test can check that the status equals 200, parse the body as JSON, and confirm that `type` equals `"workspace"`.